A developer who finds Claude Sonnet 5.6 thinking more than a simple task needs might reach for a token budget or for `ThinkingConfigDisabled`. Either one ends in a 400, and Claude Opus 5.5 and Claude Opus 5.6 respond the same way. The working control on all three is effort, which the Claude API Java SDK sets through `.outputConfig(...)`. The `.thinking(...)` call can be dropped or given `ThinkingConfigAdaptive`, with identical results.

```java
.outputConfig(OutputConfig.builder().effort(OutputConfig.Effort.LOW).build())
```